Why did a given stock move today, or over a longer window? Claude can answer that from factor decomposition combined with live news when it uses the stock move explainer in Omega Point's connector. A different need, finding securities that have particular factor, thematic or risk characteristics, is met by security screening, which the Omega Point connector for Claude also includes.